A missing **Encryption key** setting and an extra prompt to accept data retention terms share one cause on Claude Platform. In the affected organizations, an administrator attaching an AWS KMS key as a customer-managed encryption key (CMEK), which is a permanent step, first selects the workspace and then **Standard data retention** to reveal the setting. Following **Save**, the terms need a click on **Accept**. These additions apply to organizations with legacy zero data retention, or Legacy ZDR.